**Setup page won't save. Is the floor layout lost?**

Not within the current task. If the plant setup page cannot be saved during floor-view setup, the daily-production-report skill in Claude for Manufacturing keeps the layout in that task's `profile_path`, the location of the plant profile, and tells Claude to say that the layout lasts only for this task. The floor view is the skill's schematic of the plant floor with machine figures on it. One outcome it aims to prevent is a layout that exists only in the task where it was set up, so that every new thread starts from nothing.